An organization administrator named Tomasz is extending a housekeeping script that authenticates with his Admin API key. He adds a step to look up how one external identity is allowed into Anthropic, reuses the same key, and cannot get that step working.

The key is the wrong kind of credential. That step calls the Claude API's Get Federation Rule endpoint, `GET /v1/organizations/federation_rules/{federation_rule_id}`, which retrieves a workload identity federation rule, the authorization rule binding an external OIDC identity to Anthropic. This endpoint does not accept Admin API keys. It requires an OAuth access token carrying the `org:admin` scope.

Tomasz can get such a token by logging in:

```bash
ant auth login --scope org:admin
```

A workload identity federation rule is the other place the token can come from. His script then sends the token in the `Authorization: Bearer` header.